The Asana connector in Claude Tag gives Claude two abilities: filing tasks in Asana and pulling the status of Asana projects. Both work in any channel where the connector is on, so the connector's reach decides where people can ask Claude for this help. An admin sets it up under Organization settings > Claude Tag > Claude's connectors, using an Asana personal access token created for Claude.